`stream.accumulated_message.content` lists the content blocks of a finished Claude API stream in the Anthropic Ruby SDK, and it is where parsed tool input is found. Blocks whose `type` equals the symbol `:tool_use` carry that input in `block.input`. While the stream is still running, tool input comes only as fragments, so the parsed form is read from the accumulated message.

```ruby
stream.accumulated_message.content.each do |block|
  puts block.input if block.type == :tool_use
end
```